**`course_id` and `course_title` in an Academy Enrollment**

`course_id` and `course_title` describe the Claude Academy course that an Academy Enrollment belongs to. `course_id` is the course's ID and carries the `acco_` prefix. `course_title` is the course's current title in English, and it is null when the course is no longer offered to the organization. Both fields come from the Claude API's List Academy Enrollments endpoint, which requires an Admin API key with `read:academy` and a Claude Enterprise organization without HIPAA readiness enabled.

```json
"course_id": "acco_tk9do23ky8ac",
"course_title": "Claude Code 101"
```